**How can my Inference hooks server tell that an upload overwrites an existing file? I was hoping for a flag.**

There's no such flag. Nothing in a file frame separates a replacement from a fresh upload. The file frame is what Anthropic sends your AI security server for an upload covered by a file check, a beta feature for Claude Enterprise organizations.

Replacement does affect how you read the `file` object. Its `file_name` is the name of the file already stored. Everything else, meaning `media_type`, `size_bytes`, `sensitivity_labels` and `content`, describes the incoming file.

For example, if a new upload replaces a stored `q2-report.docx`, the frame shows `q2-report.docx` as the name, next to the new file's size and labels.